An inventory app for a bike shop gets typed part records from Claude by marking a struct `@Generable` and passing it with `generating:`. After the developer swapped in a model ID that he declared by hand, those calls began throwing `LanguageModelError.unsupportedGenerationGuide`.

```swift
let model = ClaudeModel(
  id: "claude-experimental-x",
  capabilities: .init(samplingParams: false, effortLevels: [.low, .high])
)
```

The app uses Claude for Foundation Models, the beta Swift package for Apple's Foundation Models framework on the OS 27 betas. In it, each `ClaudeModel` declares what it accepts, and structured output works only when the model's capabilities include it. If they don't, the package raises this error instead of quietly degrading the result.

All of the compiled-in model constants, such as `.sonnet5` and `.opus5_5`, include structured output. Returning to one of them, as in `ClaudeLanguageModel(name: .sonnet5, auth: auth)`, removes the cause of the error.